`Global config` is one of the scope labels in the Claude Code settings reference. A scope says where a key can be written, and this label marks the short group of keys that Claude Code keeps in `~/.claude.json` instead of in a settings file. The reference covers both kinds of key: every key that Claude Code reads from a settings file, plus this smaller group. `autoConnectIde` and `autoInstallIdeExtension` are two keys that carry the `Global config` scope.